**Slow or hanging responses at peak load on Claude apps gateway**

The upstream provider is healthy, yet during peak traffic Claude apps gateway responses take long to begin, seem stuck, or end in a 502 `all upstreams failed`. Each replica limits how many requests it sends upstream concurrently, and anything beyond that number queues in the gateway. Running more replicas addresses this, and so does a higher limit per replica. To confirm the diagnosis, search the gateway log for a warning that includes `client requests are open`.